**Q: I do most of my software work in Code inside Claude Desktop. The export zip will bring my working folders to the new machine, right?**

It won't. On Claude for Government, the zip file that Claude Desktop exports carries the history of your Code sessions without their folders, so you handle those yourself, and the order matters. Copy the folders you work in to the same place on the new computer. Open each one in Code and select **Trust workspace**. Only then import the zip file from **Settings > Import & export**. The move itself requires your organization's permission, Claude Desktop 6.6395.0 or later on both computers, a matching operating system, and the same tenant, meaning your agency's deployment.